Claude Sonnet 5.6 and Claude Opus 5.6 overlap in serving coding and enterprise work, and scope is what separates them. Claude Sonnet 5.6 brings speed and capability to well-scoped workloads: bug fixes, targeted code generation, data analysis, content creation, visual understanding, and agentic tool use. Claude Opus 5.6 is the starting point for complex agentic coding and enterprise work: multihour autonomous coding agents, large-scale refactoring, complex systems engineering, vision-heavy workflows, and computer use.